Someone who knows how a task should be done, but has no technical skills, can still save that approach for Claude to reuse. They pick a task that suits the purpose and explain it in a chat, and Claude handles the building and the structure. What comes out is a properly formatted skill file, a Claude Skill. Users may also write custom skills themselves.